Long GitHub Actions jobs that use Workload Identity Federation with the Claude API need a recent GitHub OIDC token on disk. When a job outlasts the Anthropic access token's lifetime, the step that fetches the GitHub token should be repeated at intervals or run in a background loop. The Anthropic SDK sees the newly written token because each access token refresh makes it read the file named by `ANTHROPIC_IDENTITY_TOKEN_FILE` again.